Marisol writes hook callbacks for a document-processing agent built with the Claude Agent SDK for Python. Her editor offers no completions for what a hook returns, since everything is a plain dictionary, and she once misspelled a key that her type checker had no way to catch. She keeps a scratch file of dictionary shapes copied from earlier hooks.

Upgrading the SDK addresses this. Version 0.2.166 added hook-specific output types: typed output classes for hooks, together with input fields that had been missing from the hook inputs. Hook implementations got precise type information in place of untyped dicts. On 0.2.166 or later, Marisol can write her callbacks against the typed output classes and the fuller input definitions, so her type checker has real types to work with and the scratch file is no longer her reference for what a hook receives and returns.